A front-end developer at a small design studio spends most days building web pages, and a client has now asked for a short video. She is comfortable with markup but has never opened a video editor, so she wonders whether the skill she already has can produce footage.

One plugin she can look at is HyperFrames. It is made by HeyGen and listed in the Claude plugin marketplace on claude.com. HeyGen sums up the plugin in four words: "Write HTML, render video." That description matches her situation, because the input it names is HTML, the language she already writes, and the output it names is video.

To look further, she can open the listing at https://claude.com/marketplace/plugins/hyperframes, which names HeyGen as the maker and links to the plugin's source.